**`result.message.stop_reason` on a succeeded batch request (Rust)**

`result.message.stop_reason` says why the message inside a `MessageBatchResult::Succeeded` result stopped. The check matters because, in Claude's Message Batches API, a succeeded request can still hold a message that was refused or cut off. With the Anthropic Rust SDK, read `result.message.text()` when the value is `Some(StopReason::EndTurn)`, and send every other value down a separate path.

```rust
match &result.message.stop_reason {
    Some(StopReason::EndTurn) => println!("[{id}] {}", result.message.text()),
    other => eprintln!("[{id}] Stopped: {other:?}"),
}
```

The variable `id` holds the line's `custom_id`.